Three platforms leave an entire model family out of their preserved thinking lists: Claude Platform on AWS, Microsoft Foundry (hosted on Azure), and Amazon Bedrock (as distinct from bedrock-runtime). Preserved thinking is what decides whether reasoning from an earlier turn remains usable. That family does have the feature on Amazon Bedrock (bedrock-runtime), Microsoft Foundry (hosted on Anthropic), the Claude API, and both offerings of Claude Models on Google Cloud. The models that follow this pattern are Claude Mythos 5.1 and Claude Mythos 5.2.